Migma, a plugin for running email marketing from Claude, lists audience tools for contacts, segments and tags. The contact tools include `migma_add_contact`, `migma_bulk_import_contacts`, `migma_create_contact_import` and `migma_batch_delete_contacts_by_email`. For segments, Migma lists `migma_create_segment` and `migma_delete_segment`. For tags, the matching pair is `migma_create_tag` and `migma_delete_tag`.